An older Claude Code hook configuration may filter session endings on a reason that never arrives anymore. Since v2.1.234, Claude Code has stopped sending one `SessionEnd` exit reason, so a matcher entry for it has nothing to match. That retired value is `bypass_permissions_disabled`. When reviewing the matchers on `SessionEnd` hooks, delete it and keep only values that Claude Code still reports, such as `logout` or `clear`.